One year from the primary completion date is the window that Anthropic's clinical-trial-protocol skill, from the life-sciences repository, gives for making a trial's results public where 42 CFR Part 11 applies. Four kinds of information go into the posting: adverse events, primary and secondary outcome measures, baseline characteristics of participants, and participant flow. The place where they are posted is ClinicalTrials.gov.